**Code review: an idle-hold setup for a Claude Code self-hosted runner**

The change adds `--hold-idle-file` to a runner in a Claude Code self-hosted environment (public beta, Team and Enterprise plans). The flag, which needs v2.1.311 or later, keeps an idle session while processes it left on the host, such as `nohup` jobs, still run, provided the host keeps touching a file. The draft runs the runner as `root` and contains these faulty settings:

```text
--release-idle-session-min 30 --hold-idle-file /var/lib/claude-hold/hold-idle --max-hold-min 30
*/5 * * * * touch /var/lib/claude-hold/hold-idle
```

**Runner user.** Under `root`, sessions can touch the file themselves. Run the runner as a dedicated non-root user.

**Directory.** Make `/var/lib/claude-hold` a local directory with mode `755`, owned by someone other than the runner's user, such as `root`. Sessions run as the same OS user as the runner, so verify that it has no write access there or to any parent directory. The target must be a regular file.

**Cap.** `--max-hold-min` caps a hold and must exceed `--release-idle-session-min`. At 30 and 30, nothing is held. Use a value such as `240`.

**Cron line.** Five minutes is too slow, since touches must come more often than every three minutes. The line is also unconditional: once sped up, it would hold every idle session on the runner until the cap. Use a check that stops matching when the job finishes, in the crontab of the directory's owner:

```text
* * * * * pgrep -x nightly-build > /dev/null && touch /var/lib/claude-hold/hold-idle
```

No setup step has to create the file, because the first `touch` does.

**Other limits.** A fresh file does not guarantee the hold. It still ends when the cap runs out or when a `--retire-at`, `--defer-shutdown-max-min`, or `--kill-session-after-min` limit arrives. Check those against the job's length.